Four of five history-rewriting bugs in a real-estate listing assistant are fixed. The fifth, a size cap that removes older photos from the transcript, has been measured and scheduled for next quarter. A manager suggests making production reject any conversation whose past has changed, so that regressions show up quickly.

On Claude Mythos 5.1 through the Claude API, preserved thinking requires each replayed `thinking` block to match the `system` prompt, `tools` and messages that produced it. Setting `prefix_mismatch_behavior` to `"error"` fails the request on a mismatch, so conversations hitting the photo cap would fail for a known reason. `"error"` should never run in production while a measured-but-unfixed cause remains. The team sets `"drop_block"` explicitly as a stopgap, which loses the reasoning after the edit point and keeps serving, and logs `input_transformations`. Regressions get caught in CI instead, where captured conversations replay with `"error"`.